Compaction on demand reached the Messages API in beta on September 14, 2026, on the Claude API. Two things turn it on: the `compact-2026-09-04` beta header and a top-level `compaction` parameter in the request. The API responds with a signed block summarizing the messages you sent. You pick the moment to compact, and the request that does it can run in the background.